Some Claude Code CLI capabilities are missing on particular providers, as web search is on Amazon Bedrock. One experimental capability has no such gap: it can be used on a Claude subscription, on the Anthropic Console, and on each cloud provider, subject everywhere to its requirements. That experimental feature is Code Mode.